# The Compliance API on the Claude Platform

On March 30, 2026, Anthropic announced that the Compliance API was available on the Claude Platform. The API gives admins programmatic access to audit logs across their Claude Platform organization, so software can request the records directly.

Anthropic explained the release by pointing to organizations in regulated industries, naming financial services, healthcare and legal as examples. Such organizations, the company said, need detailed records of who accessed what, when, and what changed. Anthropic added that compliance teams without programmatic access to this data have to depend on manual exports and periodic reviews, and that these methods don't scale.

The central piece of the Compliance API is the activity feed, a log of security-relevant events across an organization. Admins fetch activity logs from the feed and can narrow the results by three kinds of filter:

- a time range
- specific users
- API keys

Anthropic describes three uses for security and compliance teams. They can track user activity, they can monitor configuration changes, and they can integrate Claude usage data into the compliance infrastructure they already operate. These uses line up with the records Anthropic says regulated organizations need: tracking user activity addresses who accessed what, the time range filter helps with when, and monitoring configuration addresses what changed.